An engineer who wants Claude's help designing a system, a service or an architecture, or weighing an architectural decision, can get it from a skill whose stated job is to "Help design systems and evaluate architectural decisions." That skill is named `system-design`. It belongs to Anthropic's Engineering plugin and is written in `engineering/skills/system-design/SKILL.md` in the GitHub repository anthropics/knowledge-work-plugins. The plugin installs with two commands:

```bash
claude plugin marketplace add anthropics/knowledge-work-plugins
claude plugin install engineering@knowledge-work-plugins
```